**Q: We might start hiring in a new country, and meanwhile managers keep pinging me with "quick questions" about pay and hours. Which Claude for Legal agents fit?**

Both jobs belong to the `employment-legal` plugin in Anthropic's Claude for Legal repository. International Expansion Planner kicks off EOR-vs-entity planning, meaning the choice between an employer of record and an entity, along with outside-counsel briefing for a new country. Wage & Hour Q&A gives jurisdiction-aware employment Q&A for the "quick question" channel.

```
/employment-legal:expansion-kickoff
/employment-legal:wage-hour-qa
```

The first command runs the planner and the second runs the Q&A agent. Even a quick answer is a draft for attorney review, since a lawyer reviews, verifies and takes professional responsibility for anything that goes out.